**New to Claude Tag administration. What exactly is a "domain entry"?**

It is a rule about Claude's outbound network traffic. Each entry names one or more hosts and carries an action: either Claude's network requests to those hosts are allowed, or they are blocked. An entry naming `status.example.com` with an allow action lets matching requests through, while one naming `uploads.example.com` with a block action refuses them.

Entries live inside a Claude Tag Bundle, and you add them there to decide which services Claude can reach. You can manage them through the Claude Tag API, a beta that only Claude Enterprise organizations can use.